`chart reference digest mismatch` is an error that can stop Helm while you deploy the tunnel stack for an MCP tunnel in Claude Enterprise. The error shows a digest from the registry, but don't copy it into your command, because it can belong to a chart that was replaced. Compare the chart version and the digest in your Helm command with your own records or with the MCP tunnel releases list. If both values are correct, contact your Anthropic account team. For research preview tunnels, this guidance applies only on release 3.0.0 or later.